**Checklist: auditing a harness for edits that invalidate Claude's earlier reasoning**

Run through this list for any Claude API harness (the code that assembles each request) that targets a model with preserved thinking: Claude Fable 5.2 or 5.1, Claude Mythos 5.2 or 5.1, Opus 5.5 and later, Sonnet 5.5 and later, or Claude Haiku 5.5. History on these models should be append-only. Each replayed `thinking` block has a `signature` bound to what came before it, and rewriting that content costs you either the reasoning after the edit (`drop_block`) or the whole request (`error`).

**Messages.** A "yes" to any of these is a break:
- Does the harness truncate the history?
- Does it compact the conversation on the client?
- Does it inject a reminder for one turn and strip it on the next?
- Does it trim old tool results after they were first sent?
- Does a size cap remove media from earlier turns?
- Do messages pass through the app's own types and come back with something lost?

**System prompt and tools.** The signature covers these too, so they break thinking just as message edits do:
- Is the top-level `system` prompt re-rendered between requests?
- Does the `tools` list grow when a plugin connects?

**Not findings.** Do not flag the API's server-side threshold compaction or its context editing. The comparison uses the conversation as your client sent it, so changes the API makes itself never count as edits. Only compaction performed by your own code belongs on the list.